A front-end developer at a logistics company shows the threads of a Claude Managed Agents session in a small side panel. The panel fits about 20 rows, so he has been fetching everything and throwing most of it away in the browser.

The `limit` query parameter of the beta List Session Threads endpoint (`GET /v1/sessions/{session_id}/threads`) removes the need for that. It is an optional int32 that caps how many results come back per page. When it is omitted, the cap is 1000, and 1000 is also the highest value allowed, so `limit` can shrink a page but cannot make it larger than the default.

```bash
curl "https://api.anthropic.com/v1/sessions/$SESSION_ID/threads?limit=20" \
    -H 'anthropic-version: 2026-10-21' \
    -H 'anthropic-beta: managed-agents-2026-04-01' \
    -H "Authorization: Bearer $ANTHROPIC_API_KEY"
```

The remaining threads are reached through the response's `next_page` cursor.